**We're planning to move some Claude workloads to Microsoft Foundry and others to the Google-managed offering on Google Cloud. Do we lose prompt caching, or get it on only a few models?**

You keep it on both. Prompt caching, which lets the API resume from a previously processed prompt prefix to cut cost and latency, has status Available on the Messages API for all models on these platforms:

- Microsoft Foundry
- Claude Models on Google Cloud (Google managed)
- Amazon Bedrock
- Amazon Bedrock (bedrock-runtime)

That status applies to the Messages API specifically. Caching on that API is opt-in, so your requests need a `cache_control` field, placed at the top level or on individual content blocks.